**Q: I'm new to the Claude API. How many kinds of Claude are there, and where do I say which one I want?**

Anthropic currently offers four model tiers: Claude Fable, Claude Opus, Claude Sonnet and Claude Haiku. You choose one for each request by setting the `model` parameter in your API call to that tier's model ID. This Python request, where `client` is your API client and `prompt` is your text, goes to Claude Sonnet 5:

```python
response = client.messages.create(
    model="claude-sonnet-5",
    max_tokens=300,
    messages=[{"role": "user", "content": prompt}],
)
```

Changing `model` to `claude-haiku-4-5` sends the same prompt to Claude Haiku 4.5 instead. Each tier makes different trade-offs among intelligence, speed and cost, so the value you put there affects both output quality and your bill.